The review prompts of the `/written-consent` skill, which drafts board and committee consents in the corporate-legal plugin of Anthropic's claude-for-legal repository, are a six-item list to check before the consent is circulated. They cover precise resolution language, the effective date, exhibits, authorised signatories, director conflicts and, for major actions only, outside counsel review:

```
BEFORE CIRCULATING — check:
□ Resolution language precisely describes the action (no vague approvals)
□ Correct effective date
□ All required exhibits attached and referenced
□ Authorised signatories named correctly
□ Any director conflicts disclosed or resolved
□ For major actions: outside counsel has reviewed
```